On Helm, the proxy log line `connection from a non-loopback address` reports that something other than the pod's tunnel client connected to the proxy of a Claude Enterprise MCP tunnel. The tunnel client in the same pod is the only component meant to reach it. Check two things: that the chart value `networkPolicy.ingress.enabled` is `true`, and that your cluster's network plugin enforces NetworkPolicy. If you edit the value in `values.yaml`, apply the change to the install afterward.